**I have allow rules for `Monitor` in Claude Code. Those still skip review when auto mode is on, right?**

No. Since Claude Code 2.1.236, `Monitor` allow rules are set aside while auto mode is active. Monitor commands get reviewed the same way Bash commands are, regardless of those rules.

The same release closed another gap in auto mode, this one in its git status check. A repository with the setting `status.showUntrackedFiles=no` could previously trick that check into reporting a clean working tree. From 2.1.236 on, that setting can no longer fool it.